A fitness-class scheduling team adds an MCP server that speaks HTTPS with a certificate from a well-known public authority. They assume the relay in front of it will trust that certificate out of the box, the way a browser does.

It won't with default settings. The MCP tunnel proxy, used by MCP tunnels on Claude Platform (research preview), starts with no trust anchor for `https://` upstreams: `upstream.tls.ca_file` defaults to none, and `upstream.tls.include_system_cas` defaults to `false`. At least one of them must be set for any `https://` route.

For this team, trusting the system CA bundle fits:

```yaml
upstream:
  tls:
    include_system_cas: true
```

Had the certificate come from their own authority, they would set `upstream.tls.ca_file` to a CA bundle for validating upstream TLS. Setting both is allowed.